**Should a backend server use a CLI sign-in?**

Consider a backend service that calls the Claude API from a server with an identity provider, or an automated test job running in CI. The browser sign-in offered by the `ant` command-line tool is recommended for local development, and neither of these is that situation. For both, the method to set up instead is Workload Identity Federation.